**Q: We have no managed MCP servers. Can I still block users' own servers in Code sessions? Claude Desktop on 3P.**

Yes. Set the Claude Desktop configuration key `strictPluginOnlyCustomization` to `["mcp"]`. Code sessions then don't load MCP servers that users define on Claude Code's side (in `~/.claude.json`, in a project's `.mcp.json`, or with `claude mcp add`), even if `managedMcpServers` lists no server.

Before you deploy it, update all your devices to Claude Desktop 19.56994.0 or later. The key requires that version, and on an earlier one it can turn off other settings. Claude Desktop applies the key as managed policy, so it overrides user and project settings, but a separate Claude Code policy that you have deployed can replace it.